**I assume the commercial-legal plugin looks through all my matter folders by default so it has more context?**

It is set up to do the opposite. The plugin's practice-level CLAUDE.md has a `Cross-matter context:` flag, and that flag is `off` by default. The matter-workspace skill (repository anthropics/claude-for-legal) states that while the flag is `off`, a skill working in matter A "never reads" files in `matters/B/` for any other matter B. Each matter is a separate folder for one client or engagement, so the instruction keeps one client's files out of work done for another. In the skill's own words, "This is the confidentiality guarantee the setting exists to provide."